**Self-test: five situations for a transparency log verifier**

Each situation concerns the Access Transparency transparency log (beta), which is read through the Compliance API. A checkpoint is the log's signed note, and its first line is the origin, the log's fixed name.

**1. A checkpoint's first line equals the `origin` field from `GET /v1/compliance/transparency_log/keys`. Is the checkpoint shown to be yours?**
No. That field is informational. The origin line does bind the checkpoint to an organization, but you compare it with `axt.anthropic.com/<organization UUID>` as you derived it yourself. A valid signature from a key with a published fingerprint shows that Anthropic's transparency log service produced the checkpoint.

**2. A fourth line you don't recognize follows the root hash. Reject the checkpoint?**
No. Ignore its meaning, but keep it in the bytes you verify, because the signature covers it. Also ignore signature lines under another origin or with a key hash you do not hold, and keys with an unsupported `algorithm`.

**3. Your ML-DSA library asks for a context string. What do you pass?**
An empty one. An `ml_dsa_65` key signs the note body with ML-DSA-65 as defined in FIPS 204. Its `verifier_key` decodes from base64 to `0xff`, the text `axt.anthropic.com/ml-dsa-65` and the DER-encoded public key, in that order.

**4. A planned key rotation has happened. Is last month's saved checkpoint now unverifiable?**
No. Earlier keys stay in `log_keys`, so the key that signed it is still available.

**5. Your HTTP layer hands back a stored copy of the latest checkpoint. What goes wrong?**
The tree size is out of date, and newly served events look uncovered. Checkpoints are sent with `Cache-Control: private, no-store` and must never be cached. Proofs, keys, partial tiles and errors carry the same header.